Zoom's reports on chat messages and on chat sessions are fetched through two APIs associated with the classic OAuth scope `imchat:read:admin`, which is for viewing all users' history and channels. Sending a team chat message to a Zoom Team Chat user or channel with the Send IM messages API goes with a different scope, `imchat:write`. That division is set out in the `classic-scopes.md` file of the oauth skill in the Zoom plugin for Claude (anthropics/knowledge-work-plugins).